An online learning company wants a weekly agent that compiles course feedback using memory stores and skills owned by several staff members. The infrastructure team also replaces the key for its self-hosted Claude Managed Agents server from time to time, and the developer worries that doing so will break the job.

Creating the scheduled deployment with the server API key answers both concerns. A scheduled deployment runs an agent at set times, and the credential it is created with determines what its runs can access. With the server API key, runs have an administrator's access. They also continue after the key is replaced, so the weekly compilation keeps going through a key change.

A person's sign-in works differently: those runs get the default access of the `user` role, and the server refuses them if they need another person's subagent, skill, or memory store.